To respond one way to rate limiting and another way to an overloaded Claude API, Python code can compare error type names without looking at status codes. Catch the SDK's class for non-2xx responses, `anthropic.APIStatusError`, and test `e.type` against each string in an `if`/`elif` pair:

```python
except anthropic.APIStatusError as e:
    if e.type == "rate_limit_error":
        ...  # handle rate limiting
    elif e.type == "overloaded_error":
        ...  # handle overload
```

The clause follows a `try` block around a call such as `client.messages.create(...)`.